**How EFS customers learn of a detected risk**

When Anthropic's automated safety monitoring, which searches many requests for patterns of misuse, finds a risk in Enterprise Frontier Safeguards (EFS), the customer gets something to review. It is readable either from the customer's cloud storage or through an API, it can be integrated with security information and event management systems, and it leaves out inputs and outputs. Anthropic calls this review item a Safety Case.